`absent-is-not-zero.md`, shared across Anthropic's Claude for Manufacturing plugin, calls a bare count such as "35 mismatches found" true and useless. It contrasts this with a made-up example comparing production data with the ERP: "Production and the ERP agree on 412 of 447 work orders. The other 35 are all from 1–3 September, which the production export does not cover yet — so this is a window gap, not a data problem. Re-run after tonight's export." The example gives the number that agree, explains the remainder, and says what to do next.